**Thinking is on, therefore every response starts with a thinking block. That's been true for as long as I've used it, and my tests assert it. Still holds for adaptive mode?**

It doesn't, and that assertion has to go. Under extended thinking (the `budget_tokens` mode), Claude thinks at the start of each assistant turn. Under adaptive thinking, available on models such as Claude Opus 4.6 and Claude Sonnet 4.6, Claude thinks when the request calls for it, so some Claude API responses contain no thinking block.

Read blocks by their type and make no assumption about position. In the Python SDK, with `response` returned by `client.messages.create`:

```python
for block in response.content:
    if block.type == "text":
        print(block.text)
```

This loop prints the answer whether or not thinking came with it.